Tom, a paralegal supporting a small in-house team, keeps the firm billing rules in an email attachment and the matter budgets on his desktop. He wants Claude to read both and leave its results somewhere he can find them.

For an outside counsel review in Claude Cowork, he sets a working folder. First he puts the outside counsel billing guidelines and the matter budget tracker in one folder on his machine, for example `Legal-Ops / OC-Review-Q2` holding `outside-counsel-billing-guidelines.pdf` and `matter-budgets-FY26.xlsx`. Then, in the Claude desktop app, he chooses Add folder and selects it. Claude reads from that folder, and it writes the variance table and the talking points for the partner conversation back to the same place.